To announce each step of a multi-step MCP tool before running it, a handler of the form `async ({ query }, extra) => {...}` first looks for the progress token that the client sent in the request's `_meta`. If the token is `undefined`, nothing is sent. Otherwise the handler reports `progress`, `total` and `message` alongside the token. Anthropic's `build-mcp-app` skill (in the `mcp-server-dev` plugin) does this with the method `notifications/progress`, delivered through `extra.sendNotification`:

```typescript
const token = extra._meta?.progressToken;
if (token !== undefined) {
  await extra.sendNotification({
    method: "notifications/progress",
    params: { progressToken: token, progress: i, total: steps.length, message: steps[i].name },
  });
}
```